**A conversation about retrieved passages and Claude citations**

Two engineers were adding the Claude API citations feature to a retrieval-augmented generation (RAG) tool, which fetches passages called RAG chunks and sends them to `claude-opus-5-6` with a question.

**Ines:** Our retriever already cuts manuals into chunks. Does the API cut them again?

**Tomas:** That depends on how we wrap them. The API chunks documents to set the minimum granularity of a citation. If we place each RAG chunk in its own plain text document, it gets split into sentences.

**Ines:** Would Claude then be stuck quoting single sentences?

**Tomas:** No. It can cite one sentence, or chain consecutive sentences together to cite a paragraph or something longer. Plain text is the right wrapper when we want specific sentences from a retrieved chunk to be citable.

**Ines:** What about the troubleshooting lists? They are bullet points.

**Tomas:** Those call for custom content documents, where we supply the content blocks ourselves. That type is meant for cases where we need more control than automatic sentence chunking offers, such as bullets or transcripts. For RAG, we use one or more custom content documents when we want no further chunking at all, or when we want to decide on any additional chunking ourselves.

**Ines:** Could we leave citations off for low-ranked chunks?

**Tomas:** Not within the same request. We set `citations.enabled=true` on each document, and a request can't mix enabled documents with documents that don't have it enabled.